**Identifying the parent channel behind a Claude Tag setting**

A parent channel is among the settings levels that the Anthropic Terraform provider can name for a Slack channel's `environment_id` or `guest_policy`. To say which parent it is, the `anthropic_beta_claude_tag_slack_channels` data source gives the parent channel's identifier, a value that begins with `slch_`, in a read-only string called `slack_channel_id`. Under both `items.sources.environment_id` and `items.sources.guest_policy`, the member holding that string is `slack_parent_channel`.

```
items.sources.guest_policy
  slack_parent_channel
    slack_channel_id   (String, read-only)  starts with slch_
```